**Do I have to strip old thinking blocks out of a long conversation by hand?**

No. The beta Messages API (`POST /v1/messages`) has a context management edit for it, `clear_thinking_20251015`. It keeps thinking blocks for the most recent assistant turns and removes them from older turns. Add it to the `edits` array of `context_management`:

```json
{
  "context_management": {
    "edits": [{
      "type": "clear_thinking_20251015",
      "keep": {"type": "thinking_turns", "value": 2}
    }]
  }
}
```

The optional `keep` setting decides how far back thinking is retained. With `type: "thinking_turns"`, `value` is the number of recent assistant turns, two in this example. `keep` also accepts "all", written as the string `"all"` or as the object `{"type": "all"}`.